Nothing throws when PHP code compares a read-back property with an enum case in v1 of the Claude API PHP SDK, so the breakage is easy to miss during a move to API version `2026-10-21`. The comparison simply comes out false, because v1 stores the value of a case you pass. Search for such comparisons and add `->value`, turning `AllowedCaller::DIRECT` into `AllowedCaller::DIRECT->value`.

```php
$tool = CodeExecutionTool20250825::with(allowedCallers: [AllowedCaller::DIRECT]);

in_array(AllowedCaller::DIRECT, $tool->allowedCallers, true);        // false in v1
in_array(AllowedCaller::DIRECT->value, $tool->allowedCallers, true); // use this
```